User approval on every change that affects spend is the condition under which one Claude marketplace plugin works on retail advertising, according to its listing. The plugin holds full campaign read and write access, and with it handles the planning, launch and optimization of Amazon Ads and Walmart Connect campaigns. Its name is Adspirer Retail Media Ads.